A catering-menu costing app runs on the Claude API, and some of its scheduled jobs still go through the Default Workspace. Anthropic has told the vendor that its business customers ("end customers") apply to Anthropic directly for zero data retention (ZDR). The admin wants to accept the Platform Zero Data Retention terms today and deal with those jobs later.

The jobs come first. Accepting the terms turns on ZDR access to the models they cover in every workspace without 30-day retention, and that includes the Default Workspace. Caterers that Anthropic hasn't approved would get ZDR there. The vendor should finish separating traffic before accepting: one ZDR workspace for approved end customers and one 30-day-retention workspace for all others. The only vendor that may accept earlier is one that uses only a model for which Anthropic has given a later date.